**So the OpenSSL check said OK on my Docker Compose MCP tunnel in Claude Enterprise, and I'm switching to the CA that setup added. How do I know the proxy picked up the new certificate? Do I have to recreate containers?**

Look at the proxy's log first. From the deployment directory, repeat this command:

```bash
docker compose logs --since 1h mcp-proxy
```

You want a `TLS certificate reloaded` line whose time is later than the setup run that added the new certificate authority (CA). An earlier one doesn't count. Allow 2 minutes. If the line hasn't appeared by then, create the proxy and tunnel client containers again instead of waiting longer. On research preview tunnels, this guidance covers release 3.0.0 or later.